**Telling blocked developers where to ask for more budget**

*When someone hits their spend cap on our Claude apps gateway they message me asking what to do. Can the error itself point them somewhere?*

It can. Set `blocked_message` in the `admin` block of `gateway.yaml`:

```yaml
admin:
  blocked_message: request an increase at https://go.example.com/claude-limits
```

A developer blocked by a spend limit sees a `429 billing_error`, and the gateway appends your text to that error verbatim. Since the text is added exactly as written, put the whole instruction in it, such as the URL or the Slack channel where increases are requested. The field is optional. If you leave it unset, the gateway sends only its default message.